**Removing admins with the Admin API in Claude Console organizations**

The Admin API can remove an organization admin from a Claude Console organization, provided the request is made with the right credential. This does not succeed everywhere: in a few organizations the removal request returns a 400 error whichever credential is sent. A failed removal leaves the access in place, so check that the request succeeded. Claude Enterprise organizations follow a different rule and can't remove admins through the API.